Three tables have to be joined when Claude reconciles headcount in Claude Cowork: the HR system's roster (HRIS), the plan, and payroll in the general ledger. Claude learns exactly how to join them when the prompt names each one and spells out the matching keys. In Claude Academy's sample prompt, the wording that does this is "Match by cost center and employee ID."